**Whole-file rewrites by Claude Fable 5.1**

Claude Fable 5.1 has a stronger tendency than Claude Fable 5 to rewrite a complete text file where a targeted edit would do. The file that results is usually identical either way, so the drawback is efficiency. A rewrite consumes more output tokens and takes more time, except when the file is short or when most of its content is changing. A prompt instruction asking for surgical edits addresses the behavior.